**Does Hermoso Social Scheduler post without asking me first?**

According to its Claude marketplace listing, it does not. The listing for the Hermoso Social Scheduler plugin, which publishes and schedules your own posts to your own connected accounts, states: "Each post and change is shown as a preview and runs only after you approve it." That covers changes as well as new posts. In practice, the described sequence has two steps: the plugin shows you a preview of the post or change, and it carries it out once you approve. Until you give that approval, the listing says the post or change does not run.